**Worked example: inspecting a JWT-SVID before adding the Anthropic SDK**

A team runs SPIRE, the reference SPIFFE implementation, on Kubernetes and wants an inference worker to reach the Claude API through Workload Identity Federation. They have registered `https://oidc-discovery.prod.example.com` as the federation issuer. Before writing SDK code, they look at the worker's JWT-SVID, the signed identity token that Anthropic will validate.

An engineer uses `kubectl exec` to enter a pod that satisfies the registration entry's selectors and has the SPIRE Agent socket mounted. This step is required because the Workload API attests the caller; from an unattested host shell the reply is `no identity issued`. Inside the pod she runs:

```bash
spire-agent api fetch jwt \
  -audience https://api.anthropic.com \
  -socketPath /run/spire/sockets/agent.sock \
  -output json \
 | jq -r '.[0].svids[0].svid' \
 | jq -rR 'split(".")[1] | gsub("-";"+") | gsub("_";"/") | @base64d | fromjson'
```

With `-output json`, the agent prints an array of two elements: the SVID response and the bundle response. The first `jq` takes the bare token out of element 0, and the second decodes its payload. A SPIRE version lacking `-output` prints a labeled block, from which `awk '/^[[:space:]]*eyJ/{print $1; exit}'` pulls the token line.

She compares three claims:

| Claim | Expected |
|---|---|
| `iss` | The registered OIDC Discovery Provider URL, `https://oidc-discovery.prod.example.com` |
| `sub` | The worker's SPIFFE ID, `spiffe://prod.example.com/ns/inference/sa/worker` |
| `aud` | Contains `https://api.anthropic.com` |

All three match, so the team moves on to an SDK call that performs the exchange. A team on a SPIFFE implementation other than SPIRE would fetch the token with that product's CLI or Workload API client and decode the payload identically.